Claude Design (beta) is the mockup tool for front-end work in Claude Academy's AI-native SDLC playbook. After intent.md, the file stating what was asked for, has been accepted, the product owner uses it as the basis for a design mock in Claude Design. The product owner iterates on that mock and then exports it to Claude Code, which is where the build happens. The playbook presents front-end work as the clearest example of its requirements and design play.